Streaming of structured outputs, meaning incremental delivery of output that Claude constrains to a JSON schema, differs by model generation. On Claude Mythos Preview and on models with a version number of 5.5 or lower, for example Claude Haiku 5.5 and Claude Fable 5.2, the output streams in smaller pieces than it does on models later than Claude 5.5.